`claude-artifact.md` is a rendering file in the `k12-lesson-differentiation` skill, part of the GitHub repository anthropics/k12-teacher-skills. It tells Claude how to build Design pages, the US-Letter pages on a Design canvas that a teacher edits in Claude and exports as a PDF. The file warns that these pages will be printed in black and white and often photocopied. Claude may use color, but nothing may depend on it. Every page's background must be plain white (#ffffff), and each page keeps a print margin.